Whether changes requested through Claude follow a user's existing access rights is a question that the Claude marketplace listing for the Adobe Experience Manager (AEM) plugin answers directly. According to that listing, every change made with the plugin respects the AEM permissions of the person using it. The permissions in question are the user's own in Adobe Experience Manager.